**`prefix_mismatch_behavior: "error"`**

Setting `thinking.block_binding.prefix_mismatch_behavior` to `"error"` makes the Claude API reject a request in which a thinking block fails the prefix check. The response is a 400 error that names the first invalid block. The prefix check applies to models with preserved thinking, such as Claude Sonnet 5.5, and tests whether `system`, `tools`, and earlier messages are unchanged since the block was produced. The setting comes with the beta header `thinking-binding-controls-2026-08-01`. In the Python SDK, the `thinking` argument is:

```python
thinking={
    "type": "adaptive",
    "block_binding": {"prefix_mismatch_behavior": "error"},
}
```